Among the tools of the Kajabi connector for Claude are five for email and newsletters. Three of them relate to email broadcasts and sequences: `create_broadcast`, `create_sequence` and `add_sequence_email`. The other two relate to newsletters: `create_newsletter` and `create_newsletter_post`. The connector's listing says Claude can draft email broadcasts and sequences inside Kajabi.